**Claude Managed Agents: built-in and custom tools**

Claude Managed Agents, part of Claude Platform, comes with a toolset already built in. Claude uses those tools autonomously within a session. Custom tools are supported as well, and Managed Agents has its own way of adding them, so look to the Managed Agents method when you extend a session with a tool of your own.